An IT manager keeps discovering small apps that marketing and finance staff have built and put online wherever was convenient, without telling anyone. He would like to steer these colleagues somewhere visible without banning their projects.

This is shadow IT, meaning systems run outside the view of IT and security staff. Anthropic Deputy CISO Jason Clinton says it had traditionally plagued security teams, and his July 21, 2026 article on securing Anthropic's software development lifecycle explains how the company handles it.

Anthropic has its own low-code app-hosting platform. Nudges at PR time, when a pull request is made, push internal non-technical teams toward hosting their app on that platform. Clinton describes these as nudges and lists them among the Code-stage measures that shape and review code as it is created.